**Keeping SSH keys and shell startup files away from Claude**

SSH keys and shell startup files live in the SSH user's home on a remote host. In a Claude Desktop SSH remote session, they become readable to Claude once the home sits in a listed workspace folder, and they stay changeable even when `~` is listed with `mode` set to `ro`. For that reason, administrators leave the home, and parents of it like `/home`, out of `allowedWorkspaceFolders`.